**Q: In Claude Code's auto mode my spinner turned red. I assumed that means a permission check is stuck rather than the tool running. Right? And did that release change anything for our host-managed Bedrock deployment?**

Your reading is right. Starting with Claude Code 2.1.126, the spinner in auto mode turns red when a permission check stalls. Before that release, a stalled check looked like the tool was running. The same version also changed host-managed deployments, meaning those that use `CLAUDE_CODE_PROVIDER_MANAGED_BY_HOST`. As of 2.1.126, those deployments no longer auto-disable analytics on Bedrock, Vertex or Foundry, so the change applies to your Bedrock setup.